An engineering lead is tired of legal feedback that leaves her guessing who must do what. She asks what each part of the next review will actually contain.

The launch-review skill in the product-legal plugin of Anthropic's claude-for-legal repository tells Claude to output five fields for every framework category:

```markdown
### [N]. [Category]

**Checked:** [what you looked at]
**Finding:** [Clear | Needs work | Blocker | Skipped]
**Detail:** [what the issue is, if any — specific to the PRD, not generic]
**Calibration:** [per the config CLAUDE.md — this is usually an FYI / usually needs X / usually blocks]
**Action:** [what has to happen, who owns it, by when]
```

Detail must be specific to the PRD, the product requirements document. Calibration comes from the team's config CLAUDE.md, which records what blocks at that company. Action gives her the task, owner and deadline. When a category doesn't apply, the skill says to skip it with a one-line reason and no padding.